Money spent on ads that bring no sales is the problem behind the marketplace heading "Finds wasted spend". The described approach has two parts: identify by name the campaigns and the Google Ads and Microsoft Advertising search terms that are spending without sales, and prepare a preview of pausing them. The claim comes from the Claude marketplace listing for the Opus Growth plugin.